A warehouse app asks Claude to turn delivery notes into records of a fixed shape, and then updates stock counts from those records. One morning a malformed record comes back. The developer considers writing a repair function that patches missing fields and lets the stock update go ahead anyway.

The Claude API signals this case directly. Each Messages response has a `stop_reason` field giving the reason generation stopped, and the value `schema_enforcement_failed` means the output never matched the developer's schema. The correct handling has two parts: discard the output, and run no tools. For the warehouse app, that rules out both the repair function and the stock update. With the TypeScript SDK, the check belongs ahead of any parsing or tool execution:

```typescript
if (response.stop_reason === "schema_enforcement_failed") {
  // discard this output and run no tools
  return;
}
```